The Wiley Scholar Gateway connector for Claude provides two tools, meaning two named functions that the connector makes available to Claude. Its Claude marketplace listing names them as follows:

- `search_wiley_fulltext`
- `getUsageLimit`

The first name is written in lowercase with underscores and the second in camel case. Wiley Scholar Gateway itself is a connector that searches current literature from Wiley journals.